Plain cards are what the html-plan skill's blocks reference prescribes for showing a few steps in order. The html-plan plugin, in the GitHub repository anthropics/claude-plugins-community, has custom blocks for many kinds of exhibit, but a short sequence uses ordinary `div` elements instead: a `cols` wrapper holding one `card` per step, each with a numbered `h4` heading and a paragraph.

```html
<div class="cols"><div class="card"><h4>1 · Reader</h4><p>…</p></div>…</div>
```